Inlining is the treatment that Anthropic's math-olympiad skill prescribes for a lemma that runs three lines, gets its own statement and proof, and is then cited a single time. The instruction goes to the skill's presentation agent, whose job is to rewrite a proof that has been verified correct so that it reads cleanly. The skill's presentation guide, a reference file in the claude-plugins-official repository on GitHub, calls such a result an orphan lemma.